**Q:** I figured Sourcegraph was waiting on Claude 3 Opus to make code edits work in Cody, since it was the most powerful. Correct?

**A:** Not according to Sourcegraph software engineer Philipp Spiess, who singled out Claude 3 Haiku and named latency as the obstacle. In Anthropic's case study on Sourcegraph, he predicted of the Cody AI coding assistant: "Our users will soon have the ability to reliably generate code changes, especially with the Claude 3 Haiku model." He explained, "Before, no model offered the latency required to make code edits." Spiess said Sourcegraph was prototyping features for that use case at the time, so his statement was a forecast. The case study described Claude 3 Haiku as Anthropic's fastest model.